**What performs a claude.ai import**

Importing claude.ai chats and projects into Claude Desktop on third-party (3P) depends on a program that is fetched separately from the app. Unless the organization deploys the offline installer, starting a new conversation or task is what prompts Claude Desktop to download the version it requires. That program is the Claude CLI binary, and it is the same helper that runs your ordinary conversations in the app.